The top-level `cache_control:` parameter of `messages.create` in the Anthropic Ruby SDK handles prompt cache placement automatically. It is passed as a direct argument of the call, beside `model:` and `messages:`, and the cache marker lands on the last cacheable block of the request. This differs from the block-level form, where the developer writes `cache_control` inside a chosen block.

```ruby
message = client.messages.create(
  model: :"claude-opus-5-6",
  max_tokens: 16000,
  cache_control: { type: "ephemeral" },
  messages: [{ role: "user", content: "Summarize the key points" }]
)
```